Claude Code 2.1.191 improved how MCP servers are discovered and authenticated. Capability discovery, meaning the `tools/list`, `prompts/list` and `resources/list` requests, retries transient network errors with short backoff. For MCP OAuth, discovery and token requests retry once after a transient network error. In headless environments, the OAuth flow skips the browser popup and goes straight to the paste-the-URL prompt.